`Listlivesessions` and `Listpastsession` are the operation IDs of the two session-listing endpoints in the Zoom Cobrowse SDK API, as recorded in the partner-built Zoom plugin's reference in Anthropic's knowledge-work-plugins repository. The first lists live sessions and the second lists past sessions. The first ID ends in the plural "sessions," while the second ends in the singular "session."

```
GET /cobrowsesdk/live_sessions   Listlivesessions
GET /cobrowsesdk/past_sessions   Listpastsession
```